"User and Meeting Creation Chain" is a use-case guide in the Zoom plugin, a Claude plugin kept under `partner-built/zoom-plugin` in the anthropics/knowledge-work-plugins GitHub repository. It describes what it calls a common provisioning pattern in three stages: create a new Zoom user through the REST API, wait for that user to be activated, and then create a meeting for the user. The guide states that carrying out the pattern requires an understanding of user states and proper sequencing.